**Worked Example: Mapping Motion Research onto Trellis Search Tools**

Suppose a litigator is preparing a motion in a state trial court and has added the Trellis plugin to Claude. The Claude marketplace listing for Trellis states that the plugin gives Claude direct access to the largest state trial court dataset in the U.S., with dockets, rulings, verdicts and filings among its contents. The steps below pair each research need with the tools in the plugin's Search group, whose names begin with `Search-`. The pairing follows the tool names and is one possible order, not a required one.

1. **Comparable cases.** The case tools are `Search-search_cases` and `Search-get_case`. A third, `Search-get_case_complaints`, names the complaints in a case.
2. **Documents.** For documents, the group offers `Search-search_documents` and `Search-get_document`.
3. **Earlier decisions.** Rulings are handled by a similar pair, `Search-search_rulings` and `Search-get_ruling`.
4. **Outcomes.** Verdicts have a single Search tool, `Search-search_verdicts`.
5. **The assigned judge.** The group includes `Search-search_judges` and `Search-get_judge_profile`.
6. **The other side.** Parties and lawyers have separate tools, `Search-search_parties` and `Search-search_attorneys`.
7. **A proposed expert.** The tool for experts is `Search-search_experts`.

Steps 1 to 4 use the eight tools for cases, documents, rulings and verdicts, and steps 5 to 7 use the five tools for judges, parties, attorneys and experts. The Trellis Search group also contains `Search-get_specialties` and `Search-get_matter_types`, which this example does not use.